The `multiagent` object on a Claude Managed Agents (beta) agent follows the shape `{type: "multiagent_20261001", workflows?, subagents?, advisor?}`. All three members are optional, and each is written as `{type: "enabled"}` or `{type: "disabled"}`. An agent that already exists can still carry the older `coordinator` type.

```json
{
  "multiagent": {
    "type": "multiagent_20261001",
    "workflows": { "type": "enabled" },
    "subagents": { "type": "disabled" }
  }
}
```